**`connectSignalingWithRetry` in the Zoom plugin's RTMS bot example**

`connectSignalingWithRetry(signalingUrl, sessionKey)` is the retry wrapper for the signaling WebSocket in the RTMS (Real-Time Media Streams) bot example of the Zoom plugin in anthropics/knowledge-work-plugins. It calls `connectSignalingSocket` up to `config.connection_max_attempts` times. Between attempts it sleeps for a fixed `config.connection_retry_delay_ms`, and it skips the sleep after the final attempt. When no attempt succeeds, it throws an error that reports the attempt count.

```javascript
if (attempt < config.connection_max_attempts) {
    const delay = config.connection_retry_delay_ms;
    console.log(`[SIGNALING] Retrying in ${delay}ms...`);
    await sleep(delay);
}
```